A profit and loss report, a balance sheet, a cash flow report, a trial balance or a general ledger can be requested from Claude by asking in plain language. So can aging reports for Accounts Receivable (A/R) and Accounts Payable (A/P). This way of running QuickBooks reports through ordinary requests comes from the Intuit QuickBooks Plugin in the Claude marketplace.